When members of a new Claude for Government organization aren't offered an import from the web app, the fix is a request to Anthropic to turn the import on. Release 2026.12.04.1 made it on from the start for a new organization only when two conditions held: the tenant was already using the import, and the tenant's members had not come from more than one organization in the web app. The feature is called the Claude for Government Web import.